# Flashcards: fine-grained tool streaming on the Claude API

Fine-grained tool streaming sends a tool's input to the client unbuffered and unvalidated. Buffered streaming is the standard mode, in which the API holds and validates each parameter value first.

**Front:** A user-defined tool omits `eager_input_streaming`, and the request sends no beta header. Which mode applies?
**Back:** Buffered streaming. The field is optional, and omission means standard behavior.

**Front:** The same tool appears in a request with the `fine-grained-tool-streaming-2025-05-14` header. Which mode applies now?
**Back:** Fine-grained streaming, because the header affects tools whose field is unset.

**Front:** How does one tool stay buffered while that header is present?
**Back:** It sets `eager_input_streaming` to an explicit `false`.

**Front:** Which should new code use, the header or the field?
**Back:** The field set to `true`, since it replaces the header.

**Front:** What happens when the header accompanies a browser use or computer use toolset entry?
**Back:** The API rejects the request. Drop the header and set the field on the user-defined tools that need it.

**Front:** Does `eager_input_streaming: true` guarantee small, steady fragments for a strict tool?
**Back:** No. Strict tool input can arrive in larger parts or all at once when the call ends, and the block can stay open with truncated input.

**Front:** Is the feature eligible for zero data retention (ZDR)?
**Back:** Yes, although restrictions apply to Covered Models.

**Front:** Which supported models lie outside the Claude 4-series?
**Back:** `claude-fable-5-2`, `claude-fable-5-1`, `claude-fable-5`, `claude-mythos-5-2`, `claude-mythos-5-1`, `claude-mythos-5`, `claude-mythos-preview`, `claude-opus-5-6`, `claude-opus-5-5`, `claude-opus-5`, `claude-sonnet-5-6`, `claude-sonnet-5-5`, `claude-sonnet-5` and `claude-haiku-5-5`.